`kubectl patch secret` removes the stored certificate authority (CA) that setup created for a Claude Enterprise MCP tunnel on Helm, by setting four data keys to `null` (use your install's name if it isn't `mcp-tunnel`):

```bash
kubectl -n mcp-tunnel patch secret mcp-tunnel \
  -p '{"data":{"ca.crt":null,"ca.key":null,"ca-pending.crt":null,"ca-pending.key":null}}'
```

The Docker Compose equivalent runs in the deployment directory:

```bash
sudo rm data/ca.crt data/ca.key
```

Neither command can be undone. Until setup passes again, the server certificate has no way to be renewed, so run setup right away.